The platform engineer behind a travel-booking agent needs to change one server setting on Kubernetes. The newest release archive happens to be in his downloads folder, while the one he originally installed from is on a shared drive. He figures either copy of the chart will do.

For self-hosted Claude Managed Agents, a settings change should be applied from the installed release's archive, not a newer one. The server Helm chart deploys its own release's image unless your values set `image.tag` or `image.reference`. His values set neither.

Running `helm upgrade` from the newer archive could therefore upgrade both his servers and his database, without the backup that a proper upgrade calls for. He fetches the archive matching the installed release from the shared drive and runs the Helm command from its top directory.